**Samsara MCP: What the Plugin Is and How It Works**

Samsara MCP is a plugin listed in the Claude marketplace under the name Samsara, with the line "Ask Claude about your fleet and get answers from live Samsara data." It connects Claude to a user's Samsara account. According to the listing, the purpose of that connection is to let the user run day-to-day fleet operations from one place, working with live data instead of exports and spreadsheets.

The listing describes the working method in three parts. Claude uses Samsara's tools to find which queries are available for the user's account. It runs those queries against the account's live data. It also works through multi-step tasks, and the listing's example of such a task is building a weekly report.

Five tools come with the plugin, and the marketplace listing gives them by these exact names:

- `describe_query`
- `read_reference_card`
- `report_agent_experience`
- `run_query`
- `samsara_assistant`

Alongside the query-based method, the plugin offers a way to put a question to the Samsara Assistant. The user asks in plain language and gets a written answer back.

Taken together, the listing presents Samsara MCP as a link between Claude and one user's Samsara account, a set of five named tools, a method in which Claude discovers and runs queries on live data, and access to the Samsara Assistant for questions phrased in ordinary words.